The worker-classification skill in Anthropic's employment-legal plugin (claude-for-legal repository) says that analysis of an engagement that already exists should be privileged, led by an attorney and coupled with a remediation plan. Given the dollar and enforcement exposure, it says the work is likely to be paired with outside-counsel review. Its recommended next step is to escalate per the escalation table in the user's configuration, and it notes that retroactive classification typically routes to the GC (general counsel) plus outside employment counsel.